**How to find the right `rate_limit_id` and update a workspace limit in Python**

The Rate Limits API on Claude Platform changes a workspace's limits one rate limit group at a time. A group is a set of limits for one category, such as a collection of models. The code below uses the Python SDK, whose default client reads an Admin API key from `ANTHROPIC_API_KEY`. Setting workspace limits isn't offered on Claude Platform on AWS.

**1. List the model groups.** The optional `group_type` parameter narrows the list to one category, and the iterator fetches further pages for you.

```python
client = anthropic.Anthropic()

for entry in client.organization.rate_limits.list(group_type="model_group"):
    print(entry.id, entry.models)
```

**2. Match your model string.** The `models` list holds all IDs and aliases that count against the group, whether dated like `claude-sonnet-4-5-20250929` or undated like `claude-sonnet-4-5`. A string you send to the Messages API appears in exactly one `model_group` entry. Only models your organization can access are listed, so another organization may see different contents.

**3. Take the entry's top-level `id`.** The nested `group` object has its own `id` beginning with `rlg_`, which is the wrong value for `rate_limit_id`.

**4. Send the update.** This example targets the Claude Opus 5.5 group; the IDs differ among organizations, so substitute your own.

```python
entry = client.organization.workspaces.rate_limits.update(
    "rlt_01NwFawrTvAijwqn8AjKVBPS",
    workspace_id="wrkspc_01JwQvzr7rXLA5AGx3HKfFUJ",
    limits=[{"type": "requests_per_minute", "value": 2000}],
)
```

**5. Allow time.** The new value takes effect within about an hour, and the previous one governs requests until then. The call affects only the workspace. Organization-level limits can't be edited through this API, and higher ones have to be requested.